**The `delivery` argument of `client.subscribe`**

The `delivery` argument overrides automatic delivery mode selection for one subscription in the illustrative Python client SDK of MCP SEP-3415 (Events extension, created 2026-10-05, non-normative guidance). It takes `"poll"`, `"push"` or `"webhook"`.

```python
# Force poll
sub = await client.subscribe("email.received", arguments={...}, delivery="poll")

# Force push
sub = await client.subscribe("email.received", arguments={...}, delivery="push")
```

Passing `delivery="push"` is an error if the server does not support push. Passing `delivery="webhook"` is an error in two cases: the client has no `WebhookConfig` set, or the server does not support webhook delivery.